For one afternoon of testing, the developer of a bicycle-repair shop's service-estimate agent wants the server's credential check to run more often, and needs to work out how the option's name maps to YAML and to the environment.

Each setting of a self-hosted Claude Managed Agents server has a dotted key, and every dot is one level of nesting in the settings file. `health.check_interval` is written as:

```yaml
health:
  check_interval: 30s
```

Most settings, though not all, also have an environment variable. Its name is `CMA_`, followed by the key in capitals with two underscores for each dot. That turns `server.addr` into `CMA_SERVER__ADDR` and this key into `CMA_HEALTH__CHECK_INTERVAL`.

Precedence runs from variable to file to default: a variable would beat the `30s` above, which beats the `60s` default. In the Compose stack, leave file settings in the file unless the documentation says otherwise.